Contractors come and go at Nadia's consultancy, and she wants a departing person's access to Claude Code through the Claude apps gateway to lapse quickly. A colleague argues for fewer calls to the identity provider (IdP).

Both concerns are governed by one optional field in `gateway.yaml`, `session.ttl_hours`. It sets the lifetime of the bearer token the gateway mints after sign-in, and it defaults to `1`. A shorter lifetime deprovisions faster. A longer one makes fewer IdP round-trips.

```yaml
session:
  jwt_secret: ${JWT_SECRET}
  ttl_hours: 1
```

Nadia's IdP issues refresh tokens, so the CLI silently refreshes before expiry and the one-hour value doesn't interrupt anyone. That silent refresh depends on the IdP: where `offline_access` is unavailable and no refresh tokens are issued, the value should be raised to `8` or `12`.